So that users know what a study contains and agree to a download before it starts, Claude is told to retrieve the study info first in every case. Next it should lay out the sample groups with their sizes and use AskUserQuestion to ask for the subset wanted, with options such as "RNA-Seq:SINGLE (7 samples, ~4.5 GB)". These rules come from the "Instructions for Claude" in the GEO/SRA Data Acquisition reference of the nextflow-development skill, in Anthropic's bio-research plugin.